**Q: I started Remote Control in my Claude Code terminal. How can I tell it's actually connected? I don't see any status.**

Look for the `/rc` indicator. Remote Control links a Claude Code session running on your machine to claude.ai/code and the Claude mobile app, and while it is connected, an interactive terminal session shows `/rc` in the footer. The indicator is also a link to that session on claude.ai.

Two situations can make it seem missing. With fullscreen rendering, the indicator sits at the top of the conversation, so you have to scroll up to see it. Claude Code also hides it when the terminal is too narrow to fit it, so a missing indicator in a narrow window doesn't mean the connection dropped.